**Q: Tool bake-off next quarter: Cursor, Copilot, Claude Code. Where do I get hard numbers for the Claude Code column?**

Export them from the Claude Code Analytics API. Comparing Claude Code with other AI coding tools such as Copilot and Cursor is one of its common use cases. The API gives you the Claude Code side of the comparison as daily aggregated records: sessions, lines of code added and removed, commits, pull requests, accepted and rejected tool proposals, token counts, and estimated cost per model. Each request covers a single day, so pull every day of the evaluation period. You need Admin API credentials. Check how your participants sign in too, because usage from Claude subscription plans such as Pro, Max, Team, or Enterprise is not returned by this API.